`status` has the same value in a call's first running result and in a later progress update (new output sent while an async tool on the Claude Messages API is still working). The helper that adds results to the history therefore needs another way to distinguish the two. If it skips an update, the application keeps that output and sends no request. The code that waits for and collects results must change too, since Anthropic's tutorial version handles only calls that finish and has to handle new output as well.